**Decision guide: `metadata_only` or `content` for Anthropic Python SDK traces**

The Anthropic Python SDK's OpenTelemetry tracing (beta) has a setting, `traces.content_mode`, that decides whether the text of a Claude conversation is written to spans.

**Stay on `metadata_only` in production** unless your data-handling policy covers exporting prompts. This mode leaves prompts and responses out. It does not leave out everything you wrote, though: tool names and descriptions, agent names, MCP (Model Context Protocol) server names and your `conversation_id` are still exported.

**Choose `content` when you need to read what was sent and returned.** One client opts in through its constructor:

```python
content_client = anthropic.Anthropic(open_telemetry={"traces": {"content_mode": "content"}})
```

To switch every client at once, set `ANTHROPIC_OPEN_TELEMETRY_TRACES_CONTENT_MODE=content`. Either way, spans gain `gen_ai.system_instructions`, `gen_ai.input.messages` and `gen_ai.output.messages`. Three questions come before enabling it.

*Who retains the text?* Your backend does. Prompts and responses often contain user data, and Anthropic's retention policy does not apply to the exported copy.

*Can your tools read the format?* The three attributes are JSON strings that follow the message format of the OpenTelemetry GenAI conventions, which is different from the Messages API format. A message has the shape `{"role", "parts": [...]}`, and every part carries a `type`.

*Does the content fit the backend's fields?* The SDK limits content to 750,000 bytes per span, controlled by `traces.max_content_bytes`. Beyond that limit it drops the system prompt and the earliest messages first, preserves the latest turns and marks the span with `anthropic.content.truncated=true`. Backends with small field limits need a lower cap. For Honeycomb's 64 KB fields, `{"traces": {"max_content_bytes": 50_000}}` is a suitable value.